**Q: Why did the single-agent-loop-kit support-desk plan combine orders and shipping when they look like separate jobs?**

A: The two subagents were tightly coupled. The plan from the `as-tool` run, audited 2026-10-09, gave orders the verdict `merge:shipping` and shipping the verdict `merge:orders`, both with high confidence. Shipping never runs without orders: it followed orders in 96 of 96 traces that included shipping, which was 48% of all traces. It cannot start without the orders result, and it reads little, at ~760 input tokens per call. On the other side, the only job orders has in that chain is to hand over a tracking id.